"If I block the phone apps, won't people just open Claude in their phone's browser?" asked Deepak, an Owner of a marketing agency's Claude Team organization.

Mostly not. The Mobile app restriction setting, on Team and Enterprise plans, has two block options, Block unmanaged apps and Block all mobile apps, and both cover Claude in mobile browsers, meaning browsers on phones and tablets. For organizations that already have a restriction in place, mobile browsers are covered starting December 9, 2026, and admins don't need to do anything for that to happen.

Deepak should expect two gaps. Some mobile browsers can't be detected and aren't blocked, and a few parts of Claude, such as Claude Design, still open in a mobile browser. With No restriction selected, phone browsers keep working, and under every option his staff can still use Claude in a computer's browser.